For tidiness, Grace keeps everything for her test environment in one folder that gets backed up together: the configuration, the encrypted credentials file and the key that unlocks it.

That layout cancels the protection. Encrypting the secrets file of the MCP Inspector (v2) only turns "the file leaked" into "the file and the key leaked". When the key sits beside the secrets file, in the same backup, volume or repository, encryption buys nothing. Grace's first step is to move the key out of that folder and its backup.

Even with the two separated, encryption does not help against anyone who already has root, or the Inspector's own user, on the machine or in the container. If Grace cannot accept that, she should use an OS keychain or the memory store (`MCP_INSPECTOR_SECRET_STORE=memory`), which means re-entering secrets each session.